Lena volunteers as the infrastructure person for a community theatre. She is scripting a table that lists where each Claude setting in a Slack channel comes from, with an ID beside every origin. For two kinds of origin she can find no ID field to read.

Those two have none listed. In the Anthropic Terraform provider (public beta), the `anthropic_beta_claude_tag_slack_channel` data source reads a Slack channel set up for Claude Tag, and `sources` reports the settings level behind each value. Under `sources.guest_policy` and `sources.instructions`, the `default` and `slack_default` levels list no attributes of their own.

The other four levels carry identifiers. `slack_channel` and `slack_parent_channel` each hold `slack_channel_id`, starting with `slch_`. `slack_workspace` holds `slack_workspace_id`, starting with `slws_`. `slack_grid_channel` holds a `slack` block with Slack's own `channel_id` and `workspace_id`. Lena's table can show only the level name for `default` and `slack_default`, and read an ID for the rest.